`ANTHROPIC_WEBHOOK_SIGNING_KEY`, together with `ANTHROPIC_CUSTOM_HEADERS`, applies to every client that `anthropic.NewClient` builds in the Anthropic Go SDK v2 (Claude API version `2026-10-21`). Where the client's credential comes from makes no difference. Go SDK v1 was more restrictive: it read these two environment variables only when neither the environment nor a profile on disk held a credential.